**Product photo as `@Image2` in QuickDesign**

`@Image2` is where the QuickDesign skill suggests placing a product photo so that nano-banana-2 or Seedance 2.0 R2V (reference-to-video) copies pixels rather than imagining. The skill's sample prompt reads: "render the held shoe to match @Image2 exactly — replicate textures, stitching, sole color, lace pattern. Do not invent details." Describing the photo in words instead, it says, yields a generic item that fits the description, with stitching pattern, sole color, lace weave and brand-specific silhouette interpolated. For UGC (user-generated content style) product ads, the skill counts that result as a failure.